**Attaching a bucket from a script**

Scripted setups send a workspace's Sealed Safety Data to their own Google Cloud Storage bucket by updating the workspace through the Admin API. This Python SDK call passes the Enterprise Frontier Safeguards beta flag and prints the resulting storage type:

```python
client = anthropic.Anthropic()

workspace = client.beta.organization.workspaces.update(
    "wrkspc_01AbCdEfGhJkLmNpQrStUvWx",
    inference_data_privacy={
        "safeguards_storage": {
            "type": "external",
            "external_storage_id": "estrg_01SDCCSbTxrXDpWc1phhtcfK",
        },
        "human_review": {"type": "disabled"},
    },
    betas=["efs-2026-10-01"],
)

privacy = workspace.inference_data_privacy
if privacy and privacy.safeguards_storage:
    print(f"safeguards_storage: {privacy.safeguards_storage.type}")
```

Afterward the bucket's External Storage record has status `active`. The endpoint is `POST /v1/organizations/workspaces/{workspace_id}`, and the field that performs the attach is `inference_data_privacy.safeguards_storage`, labeled **Sealed Safety Data storage** in the Claude Console.